**`oneOf` and `anyOf` in MCP embedded schemas**

`oneOf` and `anyOf` are advanced JSON Schema features that drew some concern about parsing complexity during the discussion of SEP-1330, a Model Context Protocol (MCP) proposal on elicitation enum schemas. SEP-1613 (created 2025-10-06), which set JSON Schema 2020-12 as MCP's default dialect, acknowledges the concern. It answers that both features are part of the JSON Schema standard and are well supported by mature validator libraries. Implementations can use well-tested validation libraries to balance standards compliance with their parsing needs.